Installing a package, launching a test run, or kicking off the build script, then reading what comes back and choosing a next step based on it, is a familiar cycle in software development. Claude Code, the agentic coding tool from Anthropic, can carry out this cycle itself. It has direct access to your terminal, so it executes the commands and lets their output guide its following action.